**Troubleshooting: empty queries and missing results in a Claude web search stream**

These entries apply to code that parses raw server-sent events from a streamed Claude Messages API request with the web search tool. The event data comes from an example stream on `claude-opus-5-6`.

*Symptom: the logged search query is `{}`.* The logger is reading `input` from the opening event. A search call begins with a `content_block_start` whose block has type `server_tool_use`, name `web_search`, an ID like `srvtoolu_014hJH82Qum7Td6UV8gDXThB`, and an `input` that is empty at that point. The query comes afterward, in `content_block_delta` events with delta type `input_json_delta`. Concatenate their `partial_json` strings until `content_block_stop` arrives for that index.

*Symptom: JSON parsing fails on the first fragment.* A fragment is only a piece of the JSON text, and the first one can be an empty string. Pieces such as `{"query` and ` NY` become valid only when joined, giving `{"query": "weather NYC today"}`.

*Symptom: search results never show up.* The parser is probably waiting for deltas. In the example stream, the `web_search_tool_result` block has none. Its `content_block_start` event already contains the complete results, and `content_block_stop` is the very next event. Read the results from the start event.

*Symptom: results can't be matched to a call, or a field is null.* Compare the result block's `tool_use_id` with the `id` of the `server_tool_use` block before it. The `content` array holds `web_search_result` entries with `title`, `url`, `encrypted_content` and `page_age`, and a null `page_age` is a valid value.